**Q: Part of my widget ends up under the phone's notch and behind the message box in Claude. What am I missing?**

You probably aren't applying the safe area insets. In the Claude host, the widget of an MCP app (an MCP server that also serves interactive UI) receives `hostContext.safeAreaInsets`, with this shape:

```
hostContext.safeAreaInsets: {top, right, bottom, left}
```

All four values are in pixels. The `build-mcp-app` skill in Anthropic's `mcp-server-dev` plugin says to honor them for two things: device notches and the composer overlay. Those match the two problems you describe, so have your layout respect the value given for each edge.